**Political bias in AI: definition**

Political bias in AI is when a model favors one political perspective over another. Anthropic, which develops Claude, describes two ways it can look. The obvious form is easy to spot, as when a model refuses to explain one side of an issue after being asked. The subtle form is harder to notice, as when a model gives a more detailed answer to one viewpoint than to another.